**Q: We're stuck on Python 3.9, and code for handling Claude batch results fails at `match result.result.type:`. How should I write it?**

The `match/case` syntax requires Python 3.10 or later. On earlier versions, branch on the Message Batches API result type with an `if/elif` chain. This version uses the Anthropic Python SDK, with `client` as `anthropic.Anthropic()` and `message_batch` as the batch you created:

```python
for result in client.messages.batches.results(message_batch.id):
    kind = result.result.type
    if kind == "succeeded":
        msg = result.result.message
    elif kind == "errored":
        api_error = result.result.error.error
    elif kind == "canceled":
        print(f"[{result.custom_id}] Canceled")
    elif kind == "expired":
        print(f"[{result.custom_id}] Expired - resubmit")
```

It covers the same four outcomes as the `case` branches would. On Python 3.10+, `match result.result.type:` followed by `case "succeeded":` and the other three cases works.